**Worked example: one question through Anthropic's analytics stack**

Suppose a stakeholder asks an analytics agent about weekly active users since "the Q2 launch." The path below follows the design that Anthropic's data team described in June 2026, in which a runbook skill encodes a senior analyst's process and a knowledge skill routes the agent to sources.

**Clarify.** The runbook begins by clarifying the question. An agent that doesn't understand the business won't know that "the Q2 launch" refers to a specific product, or that two teams define the same term differently. Anthropic pipes in a company knowledge graph of indexed docs, roadmaps, decision logs and organizational structure, which lets the agent resolve such references and ask better clarifying questions. The team says it underrated this business context longer than any other layer.

**Find sources.** The knowledge skill, a thin router, sends the agent first to the semantic layer of compiled metric and dimension definitions; skill instruction makes that order a structural requirement. If the question maps cleanly to a defined metric, a function call returns one number, the same one that every other surface in the company produces.

**Fall back.** Lacking coverage, the router offers ~30 domain reference files on tables, columns, joins and gotchas, so the agent chooses among a few dozen curated files rather than searching a million-field warehouse. Lineage and table ranking by number of references show which upstream models feed the concept, which are deprecated and which share grain, identifying the governed model to aggregate from.

**Run and review.** The agent runs the query, and for a common request it can draw on the runbook's dozen bundled patterns, such as retention curves or funnel analysis. The result then loops through adversarial review sub-agents. Lineage also underpins the freshness and provenance signals that Anthropic surfaces in online validation.